Step 1 of the policy-diff skill in Anthropic's claude-for-legal repository has Claude read a regulatory change and list every discrete new or changed requirement in a table:

```markdown
| # | Requirement | Effective | Citation |
|---|---|---|---|
| 1 | [what it requires] | [date] | [section] |
```

Entries have to be specific. By the skill's own example, "Enhanced disclosure requirements" does not count as a requirement, whereas "Must disclose X in Y format at Z point in the flow" does.